A logistics company scripts its whole deployment, and the platform engineer would like the script to tell Anthropic where to send notifications about its Claude Managed Agents sessions. She also wants a scheduled job to swap the signing secret. She keeps looking for an SDK call to do either one.

Managed Agents webhooks, the signed POSTs that Anthropic sends when a resource changes state, have endpoints that are registered only in the Console. There is no programmatic endpoint-management API yet, so the deployment script cannot create the endpoint.

The working procedure is a manual step: open the Console, go to Manage -> Webhooks, enter the URL, choose the event types, and store the `whsec_` signing secret shown at creation. Secret rotation is supported from that same Console page. Her script can still deploy the handler and set `ANTHROPIC_WEBHOOK_SIGNING_KEY`, the environment variable from which the SDK reads the secret.